**How do I keep the cache warm while Claude waits on a long build?**

My agent uses async tools on the Claude Messages API. Claude calls `wait`, my app holds that call unanswered until the build ends, and by then the prompt cache is gone. Is there a trick?

**Answer:** The API has no request open during that wait, and a wait longer than the cache's lifetime loses the cache. To hold on to it, send the previous request again with `max_tokens: 0` before the cache expires. "Previous" means the request that Claude responded to with the wait call. Set this field on the resent body:

```json
{ "max_tokens": 0 }
```

Some kinds of request can't use `max_tokens: 0`, so confirm that yours is allowed to before relying on this.